Flight times, hotel addresses and confirmation numbers are the trip details that a business traveler can get on demand inside Claude, according to one listing in the Claude marketplace. A user who needs the address of a booked hotel, for example, can ask for it in the conversation. The plugin that offers these lookups is Otto Travel, which also books flights and hotels.